**`toolResult()` with a hand-built `BetaToolUseBlock`**

`toolResult()` on a computer toolset driver accepts a `BetaToolUseBlock` that you write yourself, which lets you try the driver with no API call. Below, `desktop` is an instance of your `BetaAbstractComputerToolset20260801` subclass (beta) in the Anthropic TypeScript SDK, and the block asks for a `left_click` at `[640, 360]`.

```ts
await desktop.toolResult({
  type: 'tool_use',
  id: 'toolu_1',
  toolset_name: 'computer',
  name: 'left_click',
  input: { coordinate: [640, 360] },
});
```